A slug, in the matter-workspace skill of Anthropic's ip-legal plugin (claude-for-legal repository), is the name of a matter and of its folder. Slugs are lowercase with hyphens, as in `acme-trademark-2026`, `zenith-dmca` and `novacorp-fto`. When a user runs `/ip-legal:matter-workspace new <slug>`, the skill tells Claude to confirm that the slug is not already present in `matters/<slug>/` or `matters/_archived/<slug>/`. If it is reused, Claude is to ask the user to pick a different one.